**My shell profile exports `ANTHROPIC_` and proxy variables. Does that matter when I recreate the self-hosted Claude Managed Agents container after editing mail settings?**

It does. On Docker Compose, restart the server from a terminal where no `ANTHROPIC_`, `CMA_`, `SSL_CERT_` or proxy variables are set. Also use the same `COMPOSE_FILE` value or `-f` options that started the stack. Then run:

```bash
docker compose up -d --force-recreate cma-server
docker compose ps cma-server
```

The second command should show `healthy`. When it shows anything else, read the logs of both services:

```bash
docker compose logs migrate cma-server
```

Keep in mind that a restart fails any risk detection check in progress.